**The advisor tool: Claude Opus 5 and Claude Fable 5.2 as executors**

The advisor tool is a beta feature that pairs an executor, the main model of the request, with an advisor model that supplies advice. The executor determines which advisors are allowed.

| Executor | Accepted advisors |
|---|---|
| Claude Opus 5 | Several, including Claude Opus 5 and Claude Fable 5.1 |
| Claude Fable 5.2 | Claude Fable 5.2 or Claude Mythos 5.2 only |

With Claude Fable 5.2 executing, naming any advisor outside those two produces a 400 error.